**Setting up logging for our first Claude Platform on AWS app. How far back should it go, and does switching it on expose our prompts to anyone?**

Anthropic's recommendation is to log your activity on at least a 30-day rolling basis. Treat 30 days as the minimum window. The purpose is to let you understand usage patterns and investigate issues when they come up.

On exposure: AWS CloudTrail is configured inside your own AWS account. Enabling logging gives neither AWS nor Anthropic access to your content beyond what billing and service operation require. One practical detail for a new trail is that inference calls are Data events, so they appear only after you configure data event logging, at additional CloudTrail cost.